Mode 4 of the gap-surfacer skill in Anthropic's regulatory-legal plugin (claude-for-legal repository) risk-accepts a compliance gap. The command uses `--accept` with a gap ID, a Rationale, and the name of someone with authority:

```
/regulatory-legal:gaps --accept GAP-002
Rationale: "Requirement applies only to [condition we don't meet]. Revisit if [trigger]."
Accepted by: [name with authority]
```

The status becomes risk-accepted. The entry is not deleted from the tracker, but it falls out of the open-gaps report.